**First request fails with `AnthropicError` since moving to TypeScript SDK v1**

*I pass no credentials in code. Someone mistyped a profile name in our env months ago and it never mattered.*

It matters now. In `@anthropic-ai/sdk` v0, an `ANTHROPIC_PROFILE` that named a missing profile was skipped. In v1, it makes the first request throw an `AnthropicError`. Correct the name or unset the variable.

If you unset it, know that the fallback order changed as well. The workload identity federation variables now come before the active profile on disk, while v0 put the active profile first. Calling `loadConfig()` with no argument follows the same order and throws the same error for a missing profile.